A platform engineer at a large software company finds that his AI coding assistant gets lost in a sprawling repository, and he asks what other firms are building to help. Zapier's plans, described in Anthropic's Claude Enterprise case study, centered on its MCP platform strategy, MCP being the Model Context Protocol that connects Claude to tools and data. At the time, Zapier was creating internal MCP servers to help Claude navigate its codebase. It was also building team-specific tools for areas such as developer experience and design. Separately, Zapier was exploring how Claude could power more sophisticated customer-facing agents through its platform; that part was still exploratory.